**New to this. My Claude agent connects to an MCP server, and I'm moving it onto message threads. Do I list the server once, the way I list tools?**

No, MCP servers are handled differently from `tools`. On a message thread (a beta Claude API feature where later turns send only new messages), `tools` goes on the create request only. The API does not store MCP server URLs or MCP authorization tokens, though, so `mcp_servers` has to be included on every request that uses those servers.

Keep its contents the same as on the create request, because `mcp_servers` is a fixed field and a different value returns a 400 error with the code `thread_fingerprint_mismatch`. One part is exempt: each server's authorization token can change from one request to the next.